Reading a million stored prompt tokens back on Claude Sonnet 5.5 or Sonnet 5.6 costs $0.10 USD. The same million costs $0.20 on four models: Claude Opus 5.5, Opus 5.6, Fable 5.2 and Mythos 5.2. For Claude Fable 5.1 and Mythos 5.1 the amount is $0.25. These are cache hit prices under prompt caching, the Claude API feature that reuses already processed prompt content. The charge is set model by model, so one figure cannot be assumed for every Claude model.